Dmitri, a product analyst, wants to send Anthropic suggestions about Claude and would happily join a user study, but he isn't sure his company permits it. His administrator can look it up in the Claude Compliance API.

`GET /v1/compliance/organizations/{organization_id}/settings` returns `product_feedback_enabled`, which reports whether the organization allows members to share product feedback with Anthropic and receive user research invitations. The admin setting is called "Product feedback and research" in Claude Team and Enterprise, and "Product feedback" in the Claude Console.

A true value is not a guarantee, because feedback can be blocked for other reasons, such as a customer-managed encryption key. Rating Claude's responses is also a separate matter. To see whether members can do that, the administrator checks `claude_ai_feedback_collection_enabled` in the same response.